**Tracing the levels behind a channel's instructions**

Several settings levels can add text to the `instructions` of a Claude Tag Slack channel, so the Anthropic Terraform provider reports their origin as a list rather than as a single object. An entry in that list has the shape also used for `items.sources.guest_policy`, with the read-only members `slack_workspace`, `slack_parent_channel`, `slack_grid_channel`, `slack_default`, `slack_channel` and `default`, six in all. The list is found in the `anthropic_beta_claude_tag_slack_channels` data source at `items.sources.instructions`.

```hcl
data "anthropic_beta_claude_tag_slack_channels" "team" {
  slack_workspace_id = "T0123ABCD"
  include_inherited  = true
}

output "instruction_levels" {
  value = data.anthropic_beta_claude_tag_slack_channels.team.items[*].sources.instructions
}
```